The advisor tool (beta) limits which models can serve as the advisor in a Claude Sonnet 5.6 request. The accepted list is:

- Claude Mythos 5.2, Claude Mythos 5.1 and Claude Mythos 5
- Claude Fable 5.2, Claude Fable 5.1 and Claude Fable 5
- Claude Opus 5.6, Claude Opus 5.5 and Claude Opus 5
- Claude Sonnet 5.6 itself

A request with any other advisor returns a 400 error. Claude Sonnet 5.5 and Claude Opus 4.8 are two examples that have to be replaced.